Aisha administers two Claude Code machines at a robotics firm. Sessions on them need to start runners of their own, so the machines must sign up with Anthropic without going through the firm's gateway.

She needs direct registration, the alternative to registering a Claude Code self-hosted runner through the self-hosted Agent Proxy. Order matters. First she reopens the runners' direct access to the Anthropic API. Then she either starts the runners with the `--no-agent-proxy-session-tokens` flag or sets an environment variable:

```bash
export SELF_HOSTED_RUNNER_NO_AGENT_PROXY_SESSION_TOKENS=1
```

The runners' registration and their own calls to Anthropic then skip the proxy. Their sessions still go through it, holding tokens that also work without it. While direct access is open, sessions can reach the Anthropic API without the proxy, so Aisha should do this only for runners that need it.